An investigation that spans deploy history, error logs, metrics, and support tickets is Anthropic's illustration of splitting work among agents: a lead agent runs the investigation, and subagents spread out across those four areas. Each specialist that receives a piece of such a job comes with its own model, prompt, and tools. Claude Managed Agents offers this approach for cases where one agent has more work than it can do well, under the name multiagent orchestration.